The Development Partner Program, in which organizations voluntarily share Claude Code sessions with Anthropic, can be left at any time. Leaving does not end the retention of what was already provided: Anthropic stores previously shared data for up to two years. Accounts on prepaid billing face one more consequence, which is that they can't rejoin from the Claude Console after they leave.